**Valid targets for `POST /v1/organizations/plugins`**

Two conditions make a Claude Enterprise marketplace (a container of plugins) a valid destination for a Plugins API upload: the organization owns it, and its source is `manual`. Members' personal marketplaces fail the first condition and are filled in claude.ai instead. A pipeline that leaves the destination out still has somewhere to land. Its plugin goes to an organization-owned `manual` marketplace that comes into existence with its first upload, known as the library marketplace.